Finding an app on Zapier, switching on an action and then cutting back what is enabled takes three MCP tools, according to the build-connector skill's Zapier reference in Anthropic's Small Business plugin. The catalog search accepts free text in its `app` parameter and is named `discover_zapier_actions`. Turning an action on relies on the `selected_api` from that search and is done by `enable_zapier_action`. Removing an action, which follows each enable as a trim, is the job of `disable_zapier_action`.